**Q: Is Chat in Claude Desktop on third-party (3P) text-only, or can Claude show charts and give me options to click? Can those drawings load stuff from the web?**

A: Claude can do both. It can present multiple-choice clarifying questions through the `AskUserQuestion` tool, and it can draw charts, diagrams, and question forms directly in the conversation.

Network access for drawings is narrow. The frame that holds a drawing can reach at most a few public library sites, and each one is reachable only if the `allowedEgressHosts` allowlist allows that site. Be aware that drawings can still lead outward through your own action: a click in a drawing can open a web link.